**Hi! My tutoring app runs long sessions on claude-opus-5-6, and old reasoning piles up. Could I hold on to just the recent bits?**

Yes, with thinking block clearing, a context editing strategy in beta on the Claude API. Claude Opus 5.6 keeps all prior thinking by default, and `clear_thinking_20251015` lets you override that to manage both context and prompt caching in conversations carrying thinking blocks from earlier turns. This Python SDK call keeps thinking from the last 3 assistant turns, with the turn in progress counted as one of them:

```python
response = client.beta.messages.create(
    model="claude-opus-5-6",
    max_tokens=16000,
    messages=[{"role": "user", "content": "Explain the chain rule"}],
    betas=["context-management-2025-06-27"],
    context_management={
        "edits": [
            {
                "type": "clear_thinking_20251015",
                "keep": {"type": "thinking_turns", "value": 3},
            }
        ]
    },
)
```

Clearing blocks invalidates the cache at the point where it occurs.